**I only get 20 skills back from `/v1/skills`, and I know there are more. Is 20 a hard cap?**

No, 20 is just the default page size. The Claude API's beta List Skills endpoint (`GET /v1/skills`) has an optional `limit` query parameter that controls how many results come back per page. It accepts any number from `1` through `1000`, and when you leave it out, the API uses `20`.

To request the largest page allowed:

```bash
curl "https://api.anthropic.com/v1/skills?limit=1000" \
    -H 'anthropic-version: 2026-10-21' \
    -H "Authorization: Bearer $ANTHROPIC_API_KEY"
```

Whatever `limit` you choose, check `next_page` in the response. If it is not `null`, pass it as the `page` parameter to get the remaining skills.